Fetching a URL and searching the web are the two jobs that an agent cannot do with the built-in tools of Claude Managed Agents when it runs on Amazon Bedrock. The tools missing on that platform are `web_fetch` and `web_search`. Their absence is a platform limit and does not depend on the model: the agent toolset itself, which also contains `bash`, `read`, `write`, `edit`, `glob` and `grep`, is in beta on Amazon Bedrock for all models through the Managed Agents API.